Hana is extending an MCP server for a bicycle repair shop. She has two features to add: reading a service manual by its name, and booking a repair slot, which has to check the input and change the calendar. She is unsure whether to build both the same way.

The Node/TypeScript guide in the mcp-builder skill of Anthropic's anthropics/skills repository, which covers v1 of the TypeScript SDK for projects already using it, separates two mechanisms. It recommends resources, data exposed by URI, for access with simple URI-based parameters and for data that is relatively static or template-based. It recommends tools for complex operations that require validation and business logic, and for operations with side effects or complex workflows.

By those criteria the manual suits `server.registerResource()`, since a name in a URI identifies it. The booking validates input and changes state, so it suits `server.registerTool()`.